Rows in the Usage and Cost Analytics API (beta) each stand for one combination of the dimensions listed in `group_by[]`. A request grouped by `service_tier` alone, for example, gets one row for each tier, covering the whole requested range. When a request sets neither `group_by[]` nor `time_bucket_width`, the parameter that splits results by time, nothing divides the data, and the response consists of a single row totaling the entire range.